**Q: We're hosting Agent Battle on Cloud Run and someone's bot briefly showed "bot offline" in the middle of a run, then came back by itself. What could cause that?**

One documented cause is Cloud Run's limit on connection length. In Agent Battle (anthropics/cwc-workshops), each Minecraft bot holds an outbound WebSocket to the event server. According to the event server README, WebSocket connections on Google Cloud Run are capped at 60 minutes.

When a connection reaches that cap, the bot reconnects automatically. If the cutoff lands during a run, the visible effect is a few seconds of "bot offline" before the bot is connected again.